**Q: I want my agent to convert distances, temperatures and weights. Should I build three separate tools, one per category?**

One tool can cover all three. In the Claude Agent SDK, a custom `convert_units` tool can take an enum parameter, one limited to a fixed set of values, for the category, and Claude picks the unit type and units from the request. In TypeScript the input schema passed to `tool()` is:

```typescript
{
  unit_type: z.enum(["length", "temperature", "weight"]).describe("Category of unit"),
  from_unit: z.string().describe("Unit to convert from, e.g. kilometers, fahrenheit, pounds"),
  to_unit: z.string().describe("Unit to convert to"),
  value: z.number().describe("Value to convert")
}
```

That same tool serves "Convert 100 kilometers to miles.", "What is 72°F in Celsius?" and "How many pounds is 5 kilograms?". In Python, the enum requires a full JSON Schema dict. For a pair the handler doesn't support, return `isError: true` (`"is_error": True` in Python).